An engineer at a chess-training site believes her game-annotation agent is offline because she reviewed the environment's network setting. The tool list, she assumes, can stay untouched.

That assumption holds only partly in Claude Managed Agents. Of the environment's `networking` choices, only `limited` restricts `web_fetch` and `web_search`, the two web tools in the prebuilt `agent_toolset_20260401`. Under any other choice, the setting does not restrict them, and a bare toolset entry enables both. The place to control them is the toolset's `configs`, where both should be listed explicitly:

```json
{
  "type": "agent_toolset_20260401",
  "configs": [
    { "name": "web_fetch", "enabled": false },
    { "name": "web_search", "enabled": false }
  ]
}
```

Her agent annotates games from local files, so both stay `false`. If it later has to read a tournament page from a URL, she sets `enabled: true` on `web_fetch` alone.